**Could any engineer on my team create their own credential for the Claude Admin API, or does someone senior have to do it?**

It depends on the credential. A Console Admin API key (the kind starting with `sk-ant-admin...`) can be provisioned only by an organization member who holds the admin role. An access token with the `org:admin` scope has the same condition for users: without the admin role, a user can't obtain one.

The third option works differently. The Admin API also accepts a personal key or a service account key that is scoped to the organization, and such a key has the permissions of its linked account. An engineer's personal key can do what that engineer's account is allowed to do, and nothing beyond that.